**"Vertical" assistant, not general-purpose. Non-promptable?**

Not for that reason alone. The classification looks at what end customers (your own customers) can enter and receive, and a single subject area doesn't settle either question. An assistant that covers only one field, such as legal research, is still promptable if end customers can ask in their own words and get Claude's answers as written.

To be non-promptable, an offering needs a limit on the instructions, the output, or both, enforced by guardrails in your product. A system prompt alone isn't enough. The label matters once you offer Enterprise Frontier Safeguards (EFS) or, on certain models, zero data retention (ZDR), because it sets which end customers you can serve.